**We run Claude Platform on AWS and want Safety Cases delivered to our storage, but our bucket's role is named `anthropic-efs-ingest`. What's the migration order?**

On Claude Platform on AWS, step one is asking your Anthropic account team, before you do anything else. In Enterprise Frontier Safeguards (EFS, in beta), a customer-owned Amazon S3 bucket whose roles have fixed names like that one can't receive Transcripts and Safety Cases, and you must not use the setup file (the CloudFormation template or Terraform file from the Claude Console) to update that bucket's setup.

The route is a new bucket. Select it under both **Sealed Safety Data storage** and **Safety Case and Transcript storage** before you save the workspace. Read the dialog's file first: if it has fixed role names, don't run it, and contact your account team.